Grant writers at small nonprofits use Desta's drafting app, which he is moving to Claude Opus 5. A colleague tells him to copy the "try harder" setting from another team's coding agent on Claude Opus 4.8. Desta would rather begin from a value chosen for his own model.

The setting is `output_config.effort`. The `migrate` subcommand of the `claude-api` skill, an Agent Skill bundled with Claude Code, includes a step called effort calibration: it recommends a starting value for that parameter based on the target model. For Claude Opus 5, the example recommendation is the model's default, `high`. The other team's `xhigh` matches the recommendation for coding and agentic use cases on Claude Opus 4.8 and Claude Opus 4.7.

Desta runs `/claude-api migrate` with his target and scope, and treats the suggested value as a starting point.